**CircleCI MCP Server**

The CircleCI MCP Server is a remote server, and CircleCI is the party that hosts it. It connects Claude directly to a user's CI/CD pipelines. According to its Claude marketplace listing, it gives the user a conversational interface to four kinds of data: pipelines, workflows, jobs and artifacts. This is the same data a user would normally reach through the CircleCI CLI (command-line interface) or the CircleCI dashboard.